With only a ticket's title and a brief description as input, a Claude-based support ticket router should aim for routing accuracy of 90 percent or more. That target is relevant when keeping the token count low is crucial. Teams test it by supplying different amounts of context and measuring accuracy for each. The name for this success criterion, which looks at performance with minimal context, is prompt efficiency.